**Labelling a registered bucket in the Claude API**

A bucket registered as External Storage in the Claude API can carry a label that people find easy to read. The label is optional and may be 1 to 255 characters long, so an empty string is too short. Storage that was never labelled comes back with null in that field. The parameter is `display_name`, passed in the body of the beta request `POST /v1/organizations/external_storage` with `efs-2026-10-01` in the `anthropic-beta` header.